Thirty days of data, exported as a CSV and split by campaign, is what an owner without an ad connector is asked to send from their ads platform. In exchange the owner gets Claude's read, a set of recommended changes, and click-by-click directions for each change. The sample promise reads: "Send me that file and I'll have the read and the recommended changes back to you, with the exact clicks to make each one." This is the export route modeled by the ad-manager skill in Anthropic's Small Business plugin.